**Where in AWS do I ask for permission to use Claude? And will I find the same models no matter which region I pick?**

Open the AWS Console, go to Bedrock, then Model Access, and request access to Anthropic models there.

The selection isn't uniform. Which Anthropic models Amazon Bedrock offers varies by AWS region, and AWS's documentation on model availability by region has the latest information, so consult it before settling on a region. To print the inference profile IDs (the prefixed model IDs used in requests) that you can call from a given region, run this AWS CLI command with your own region substituted:

```bash
aws bedrock list-inference-profiles --region us-west-2
```